`eager_input_streaming` is the tool field that enables fine-grained tool streaming, in which the Claude API passes along a user-defined tool's input as it is generated, with no server-side buffering or JSON validation. The feature is eligible for zero data retention (ZDR), so a workload that requires ZDR is able to use it. One condition limits that eligibility: restrictions apply when a request uses one of the Covered Models. The applicable endpoint is `/v1/messages`.